**Leftover processes and file ownership in the Inspector container**

stdio MCP servers can leave processes behind, so a container that launches them needs something to reap those processes. That job goes to `tini`, running as PID 1. Write access is restricted too: the application runs as `node`, a non-root user limited to writing its home directory, and the installed package belongs to `root`. These choices, together with a digest-pinned `node:22-slim` base and no dependency install scripts, describe the MCP Inspector v2 Docker image.